Two questions help when writing a Workload Identity Federation rule for the Claude API with the Anthropic Terraform provider. Does the rule truly have to reach every workspace in the organization? If so, use `applies_to_all_workspaces`; otherwise `workspace_id` is the preferred choice. Do your workloads mint their identity tokens with a custom audience? A yes is the one reason to fill in the match field named `audience`.